In a school-newsletter builder, Claude hands each finished article to a layout function as one long argument. Chat text streams smoothly, but the article preview stays blank and then fills in a single jump.

That jump comes from buffering. Unless told otherwise, the Claude API holds back each tool-input parameter, so `input_json_delta`, the streamed tool input, lands in one burst at the end. Setting `eager_input_streaming: true` on the tool itself stops the buffering. With the TypeScript SDK's beta helper, on `@anthropic-ai/sdk` 0.136.0 or later:

```typescript
const placeArticle = betaZodTool({
  name: "place_article",
  description: "Place an article in the newsletter layout",
  inputSchema: z.object({ body: z.string() }),
  run: async ({ body }) => `Placed: ${body}`,
  eager_input_streaming: true,
});
```

Earlier releases need the flag spread onto the returned tool. With eager streaming, the tool runner never calls `run()` on input that fails the Zod schema, and JSON that it cannot parse rejects the iteration.